**Create Session with S3 resources (Anthropic beta API)**

Create Session creates a session in Anthropic's beta API. In a session that has an `s3_mount` or `s3_object` resource, a request that includes `initial_events` tries to start the sandbox and does not wait for it. If the sandbox does not start, the session is still created. Messages that the session accepted in `initial_events` are kept in that case, so a client should not send them again.

```
POST /anthropic/v1/sessions
```